# Decision Guide: Planning a Headless Zoom Video SDK Bot on Linux

Headless video conferencing bots are among the uses that the Zoom plugin's `video-sdk/linux` skill attributes to the Zoom Video SDK for Linux, a C++ library. The same skill credits it with raw media capture and injection, cloud recording, live streaming and real-time transcription. A few choices shape such a bot.

**Does the bot take media out of the session, or put media in?** To take it out, use raw data access, which captures raw frames as YUV420 video and PCM audio. To put it in, use raw data injection, which sends custom audio or video into sessions. For shared content, the SDK can share a screen or inject a custom share source.

**Which headers match that choice?** The core headers in `include/zoom_video_sdk/` are `zoom_video_sdk_api.h`, `zoom_video_sdk_interface.h`, `zoom_video_sdk_delegate_interface.h` and `zoom_video_sdk_def.h`. Feature-specific interfaces are in the `helpers/` folder. Video injection corresponds to `zoom_video_sdk_video_source_helper_interface.h`, and virtual audio to `zoom_video_sdk_audio_send_rawdata_interface.h`.

**How does a machine without a soundcard handle audio?** One option is installing `pulseaudio` with apt. The other is a virtual audio speaker/mic set up in code, and this is the one the skill recommends.

**What is needed whichever way these go?** The skill's apt prerequisites are `build-essential`, `gcc` and `cmake` for building, then `libglib2.0-dev`, `liblzma-dev`, a group of `libxcb-*` packages, `libgbm1`, `libxtst6`, `libgl1`, `libnss3`, `libasound2` and `libpulse0`. A log directory is made with:

```bash
mkdir -p ~/.zoom/logs
```